To see when they gave each heart to an artifact in Claude, a user can look in their data export, which records the time of every heart and adds the artifact's link if that artifact remains public. The same export answers which artifacts the user added, or asked to add, to their profile or Explore, and it also contains the user's Claude profile.